For three days, a helper agent in a community theater's production planner has been waiting for the director to approve a lumber order. The set design has since changed, and the developer wants the helper out of the way. Does it have to be stopped first?

It doesn't. In a Claude Managed Agents multiagent session (beta), that helper is a subagent thread in the `requires_action` state, meaning it is parked on a pending tool call that needs the client. Archiving requires an idle thread, and `requires_action` counts as idle for this purpose. The developer can archive the thread directly and skip `user.interrupt`, which is needed beforehand only for a thread that is running.

One thing to check is where the thread came from. A thread belonging to a dynamic workflow run can't be archived while that run remains open.